**How to start using Code Review in a Claude Team or Enterprise organization**

Code Review is out of research preview, and Anthropic has made it generally available to Claude Team and Enterprise organizations. An admin does the setup, which takes three steps.

1. Enable Code Review in Claude Code settings.
2. Install the GitHub App.
3. Select the repositories.

**Choosing a review level**

Admins can also tune Code Review for each repository by picking a review level. The Review level menu in a repository's Code Review settings offers three choices: Quick, Standard and Deep. Standard is the default. Because the level belongs to the individual repository, an admin who has selected three repositories could set the first to Quick, keep the second on Standard, and set the third to Deep.

**Checking the credit offer**

An admin at a Claude Enterprise organization has one more item to look at. When Code Review became generally available, Anthropic put Code Review credits of at least $10,000 on offer to eligible Claude Enterprise organizations, and terms apply. Two time limits govern the offer. The claim deadline is January 15, 2027. The expiry is counted from the date of the claim, with the credits lapsing 30 days after the organization claims them, so an earlier claim also means an earlier expiry.